**Writing a TypeScript helper that takes a Claude Managed Agents session and returns its Console link. Which property holds the workspace?**

None does. The session response has no workspace field, so the helper needs the workspace as a second input. For a key in the organization's Default workspace, pass `default`. For any other workspace, copy the workspace ID from the Anthropic Console's URL bar, or keep it as a config value beside the API key.

```ts
function traceUrl(workspace: string, sessionId: string) {
  return `https://platform.claude.com/workspaces/${workspace}/agents/sessions/${sessionId}`;
}

const session = await client.beta.sessions.create({
  agent: agent.id,
  environment_id: environmentId,
});
console.log(traceUrl(workspace, session.id)); // workspace comes from your config
```

The value must name the workspace that owns the API key which created the link's session.